`/ship` in Claude Code may print steps to create and save a token when you use gitlab.com, bitbucket.org, or Azure DevOps. Follow those steps in another terminal, let Claude's review finish, and then type the same command again. On GitLab, the token to create is a personal access token with the `api` scope. If a sign-in dialog appears instead of printed steps, follow the dialog's steps.